**Setup tokens** is the area of a Claude Enterprise MCP tunnel's page where an Owner revokes a setup token. Ask for that revocation as soon as setup passes. The install has no use for the token once it's running, and the token stays powerful until it is revoked or expires: its holder can add a certificate authority (CA) to the tunnel or revoke one. If several tokens were created for the tunnel, handle each of them. If none was ever created, there is nothing to revoke.